# Questions and Answers: How the Legal Builder Hub Vets a Skill

The Legal Builder Hub plugin in Anthropic's claude-for-legal repository installs community legal skills. These answers explain what it examines beforehand.

**What happens to a community skill before it is installed?**
Three things happen to every one: it is shown raw, it is scanned for prompt-injection patterns, and it is evaluated against the Legal Skill Design Framework.

**Why does the installer show the raw file?**
The installer displays the full `SKILL.md`, not an AI summary, before anything is written. The README calls a summary "a convenience" and argues that "a skill that does something dodgy has to do it in text the raw display will show."

**Which patterns do the scans look for?**
They look for override or authority claims, reads and writes that are out of scope, external URLs, hidden unicode, shell execution and requests for credentials. The installer runs such a scan, and so does the `skills-qa` skill.

**Does a clean scan mean that a skill is safe?**
No. The scans are AI-heuristic scans and are explicitly labeled that way. A clean result is not a security audit, and the README treats it as a prompt to read the text yourself.

**Can I evaluate a skill before installing it?**
Yes. `/legal-builder-hub:skills-qa [skill]` assesses it against the Legal Skill Design Framework on design, failure modes and trust surface, with a prompt-injection heuristic scan included.

**How would a related skill come to my attention?**
`/legal-builder-hub:related-skills-surfacer` proposes community skills from what you have been doing. You can call it directly, or a hook can trigger it after a task.

**Who makes the final call?**
The user does. In the README's words, "The plugin helps you find and evaluate; you decide what to trust."